# How to Build a Peer Set in the Initiating-Coverage Skill

Comparable companies analysis values a target company by reference to similar companies, called peers. The Task 3 (Valuation Analysis) workflow of the initiating-coverage skill, in the equity-research plugin of Anthropic's financial-services repository on GitHub, gives Claude these instructions for choosing peers and collecting their numbers.

**1. Screen candidates.** The primary requirement is that a peer belongs to the same industry or sector as the target. Four further criteria apply: a similar business model, comparable size (market cap and revenue), a similar growth profile, and similar geographies.

**2. Settle on 5-10 companies.** The workflow's template list mixes direct competitors, an adjacent player, a company with a similar business model, and a regional competitor. The rationale for every peer selected has to be documented.

**3. Collect market data for each peer.** This covers the current stock price, diluted shares outstanding, market capitalization, total debt and cash (needed for the enterprise value, or EV, calculation), and enterprise value itself.

**4. Collect operating data.** For the Last Twelve Months (LTM), gather revenue, EBITDA, EBIT and net income. For the Next Twelve Months (NTM), gather consensus estimates. Add the revenue growth rate and the EBITDA margin.

**5. Use the right data provider.** FactSet, CapitalIQ and Bloomberg are preferred. Company 10-Ks and 10-Qs supply actuals. Consensus estimates may come from Yahoo Finance or Seeking Alpha if professional tools are unavailable.